**`max_tool_iterations`**

`max_tool_iterations` limits how many rounds of tool use one turn can take in `shopping_agent_runtime`, the Messages API turn loop for the shopping agent in anthropics/commerce-agents. A turn proceeds in rounds of model output and tool calls, and after `max_tool_iterations` rounds the last round runs without tools. The text of the reply is the turn's last round, arriving after the components and the chips. With a model before 5.5, a different loop applies in which the turn ends on its chips.